A new finance operations lead at a logistics group inherits a messy close: the cash account doesn't match the bank, the receivables total disagrees with the customer detail, and two sister companies report different amounts owed to each other. He wonders whether one tool covers all three problems.

The reconciliation skill in Anthropic's finance plugin, from the anthropics/knowledge-work-plugins repository, is meant for each of them. Its description names bank reconciliations, GL-to-subledger reconciliations (general ledger control account against detailed records), intercompany reconciliations between related entities, and identifying and categorizing reconciling items, the individual differences between two records. The skill also covers aging analysis, which tracks how long an item has been outstanding, and escalation of items that need a supervisor's or controller's attention. The plugin lists a `/reconciliation` command for this work. The skill does not provide financial advice, and qualified financial professionals should review reconciliations before sign-off.